Nobody can quietly swap the contents behind a deployed image tag in the example Terraform setup for running the Claude apps gateway on ECS Fargate, published in anthropics/claude-code. In production, the README recommends going further by letting only the CI or image-promotion pipeline push images, not operators' own credentials. The built-in guarantee comes from how the module configures its ECR container repository: tags are immutable, and images are scanned on push.